The Zoom plugin's Video SDK iOS runbook, found among the partner-built plugins in Anthropic's knowledge-work-plugins repository, includes a step titled "Confirm Cleanup + Upgrade Posture". For a Zoom Video SDK iOS app, it advises leaving or ending the session and releasing helper/client resources. It advises removing listeners to avoid duplicate callbacks on rejoin. It also says to re-check SDK version compatibility before deployment updates.